Keeping a recurring agent run at the same local hour all year needs no seasonal adjustment in the Claude Managed Agents beta. Scheduled deployments compare the schedule with the wall clock of the chosen zone, so `"0 20 * * *"` in `America/New_York` means 8:00 PM there whether EST or EDT is in effect. The timing is written as five POSIX cron fields in the order `minute hour day-of-month month day-of-week`, and the zone as an IANA name like `"America/Los_Angeles"`. They go in `expression` and `timezone` inside the deployment's `schedule`.